A support team lead packaged his ticket-triage routine for Claude, but on his work account there is no option anywhere to add it. The routine would be a custom skill, and on Claude Team and Enterprise plans an organization owner can turn off skill creation for users.

Two settings can explain the missing create or upload option. The organization may have **User-created skills** turned off. Alternatively, on Enterprise plans with custom roles, his role may not include the **Create skills** capability. Either way, the person to contact is the organization owner if he needs to build his own. In the meantime he can still enable and use the skills that the owner has provisioned.